**Test prompts in skill-creator**

The skill-creator skill (anthropics/claude-plugins-official) tells Claude what to do once a skill draft has been written: come up with 2-3 realistic test prompts, the kind of thing a real user would actually say. Claude shares them with the user before running them. The suggested wording, which need not be used exactly, is "Here are a few test cases I'd like to try. Do these look right, or do you want to add more?" After that check, Claude runs the prompts.